An administrator at a large agency has been giving each client team its own Claude Code rules. When he tries to add one more team, the call fails with HTTP 400.

He reads `error.details.error_code` in the response body and finds `rbac_group_order_limit_exceeded`. The endpoint `POST /v1/organizations/claude_code/managed_settings/rbac_groups/{rbac_group_id}` returns this code when the RBAC Group order already has the most groups allowed. That order, `rbac_group_order`, is the list that new group settings join at the end.

The fix is to delete another group's settings first, for instance those of a team whose project has ended, and then send the write again. The endpoint is part of the Claude Code Managed Settings API, which is in beta, limited to Claude Enterprise organizations, and needs the header `anthropic-beta: ce-claude-code-managed-settings-2026-10-06` on every request.